**Drawing firewall rules for a build-fixing agent**

A game studio is setting up an agent that repairs broken nightly builds. Its network administrator drafts two inbound rules: one so that the vendor can log in for support, and one so that the central server can push jobs to the machines that run commands.

With self-hosted Claude Managed Agents, neither rule has a purpose. You run the server, its database and the sandboxes, and Anthropic has no remote access to the server or to its log.

The second rule points the wrong way. Workers, the programs that take work from the server and run the agent's shell and file tools in sandboxes, connect to the server. The server never connects to a worker. The studio's applications also connect to the server. The administrator should allow traffic from applications and workers toward the server, and drop both drafted rules.